**Q: I've built a few multi-agent setups. Where in the StockPilot workshop does the question of a second agent come up, and does it force one on you?**

It comes up in Cycle 3, and the StockPilot workshop leaves the choice to you. You run task F2, the promo reorder with forecast, and look for the confidence figure, asking Claude Code "Where does the number get lost?" The suggested changes are to enable the `forecasting` skill and drop the `forecast_demand` tool. After that, you decide how, or whether, a second agent gets involved. Verification covers two tasks, F2 and R7:

```bash
uv run evals --agent starter --task F2,R7
```